Captured telemetry content from the Claude add-in for Microsoft 365 is limited to 4,000 characters by default, and no setting raises that limit past 32,000. A configured value of 100,000, for example, is treated by the add-in as 32,000. The setting behind these numbers is the managed-configuration key `otlpAttrMaxChars` ("Telemetry attribute length limit") of Claude Desktop on 3P, meaning third-party deployments.